**Q: How can I tell whether bad clicks from Claude's computer use tool are a scaling bug or a resolution problem?**

Check whether the misses share a direction. Clicks that are always shifted the same way point to scaling. Claude gives coordinates in the pixel space of the screenshots you return, so applying them directly to a display of another size produces a steady offset. Multiply each coordinate by screen size divided by screenshot size before clicking. On a macOS Retina display, include the 2x device pixel ratio: halve Claude's coordinates, or downscale the screenshot by 2x before sending it.

If accuracy is poor everywhere, the likely cause is a resolution that's too low. Try 1280x720 as a baseline and compare.